The Anthropic Rust SDK, launched in public beta on December 16, 2026, calls the Claude API from Rust. It provides typed requests and responses, streaming, structured outputs, retries, pagination, and OpenTelemetry tracing. Install it from crates.io:

```bash
cargo add anthropic
```

Until the SDK reaches version 1.0, minor releases can include breaking changes.